**How to run the AI-assisted approach of `/pdf-viewer:fill-form`**

These are the steps that the `/pdf-viewer:fill-form` command, part of Anthropic's PDF Viewer plugin, gives Claude for its AI-assisted way of completing a PDF form. They rely on two calls: `display_pdf`, which opens the document, and `interact`, which carries the actions `get_screenshot` and `fill_form`.

1. **Open the form.** Call `display_pdf` and leave out the `elicit_form_inputs` option. Inspect the returned `formFields`, where each field has a name, a type, a page and a bounding box.
2. **Decode cryptic names.** If the names look like `Text1` or `Field_7`, call `interact` with `get_screenshot` for every page that contains fields. The printed label beside each bounding box reveals what the field is.
3. **Get a value for each field.** Either infer it from the conversation, as with a name, date or email, or ask the user. A question should refer to the field by its visual label, for example "the 'Date of Birth' box on page 1".
4. **Write the values.** Call `interact` with `fill_form`, passing name and value pairs in this shape:

   ```
   fields: [{name, value}, ...]
   ```

   For a checkbox or radio button, the value is `true`/`false` or the option string.
5. **Capture the result.** Call `interact` with `get_screenshot` again for each page that was filled.
6. **Review with the user.** Show the filled pages and ask the user to confirm them or make edits.

Screenshots serve two purposes in this sequence. In step 2 they identify fields before filling, and in step 5 they record what was written so that the user can check it.